**Did the example forget a schema for `wait`?**

*Every Claude tool I've ever defined had a description and a JSON schema. The `wait` entry in Anthropic's async tool loop example has neither. Is it incomplete?*

It's complete as written. The wait tool entry carries exactly three keys, `type`, `name` and `max_wait_seconds`, and has no `description` or `input_schema`. The shape you're used to belongs to the custom tools beside it, `run_tests` and `list_packages`, which each have `name`, `description` and `input_schema`. Compare the last two entries of the Python example's `tools` list:

```python
{
    "name": "list_packages",
    "description": "List the packages in the repository.",
    "input_schema": {"type": "object", "properties": {}},
},
{"type": "wait_20261101", "name": "wait", "max_wait_seconds": MAX_WAIT_SECONDS},
```

The `type` value is `wait_20261101`, the `name` is `wait`, and `MAX_WAIT_SECONDS` is 600 in that program.